An address, a certificate, and a key are what you must supply after setting `egress.gateway_enabled: true` in self-hosted Claude Managed Agents. Sandboxes find the egress gateway's proxy port through `egress.gateway_proxy_address`. The gateway certificate authority's PEM certificate goes in `egress.ca_cert_file`, and the key that the gateway presents to the server goes in `egress.gateway_key_file`, both as file paths. The server's second listener, used by the gateway alone, binds every interface at `:8410` unless you change `egress.gateway_listen`.

```yaml
egress:
  gateway_enabled: true
  gateway_proxy_address: gateway.example.com:3128
  ca_cert_file: /etc/cma/gateway-ca.pem
  gateway_key_file: /etc/cma/gateway-key
```

The address and paths shown are placeholders.